A coding assistant built on Claude Sonnet 5.5 shows a file edit appearing on screen while the model is still writing the function arguments. The edit tool's arguments have to match a schema, and the developer wants to know how they arrive.

This setup pairs streaming with strict tool use, where `strict: true` on a tool applies the grammar pipeline behind structured outputs. Both "Streaming messages" and "Fine-grained tool streaming" contain notes on strict tool inputs. Those notes describe only models later than Claude 5.5.

Claude Sonnet 5.5 sits in the earlier group: Claude Mythos Preview and every model with a version number of 5.5 or lower. The developer should skip the strict-input notes in both places when writing the preview code. They become relevant if the assistant's `model` changes to a later one, such as `claude-sonnet-5-6`.